Claude Sonnet support for Enterprise Frontier Safeguards (EFS) for customer traffic covers four versions on the Claude API and on Claude Models on Google Cloud (Anthropic managed): Sonnet 5.6, Sonnet 5.5, Sonnet 5 and Sonnet 4.6. EFS for customer traffic is what a company uses when it offers EFS to its own customers, and these versions have it in beta on the Messages API. The EFS model lists for Amazon Bedrock (bedrock-runtime) and Claude Models on Google Cloud (Google managed) contain no Sonnet version.